**When things take effect in Claude Managed Agents**

Several Managed Agents operations act earlier or later than their names suggest. This passage follows one session and its environment, the configuration template identified by `environment_id`, in time order.

The first moment is session creation. Attached resources, which are files, GitHub repositories and memory stores, get resolved right then. A bad `file_id` or a repository out of reach is reported by the create call, well before the agent could trip over it in the middle of a run.

The sandbox follows a later schedule. Creation alone neither starts work nor provisions it. If the request carries no `initial_events`, the session is merely registered, and its sandbox appears the first time the session needs one. A successful create call thus shows that the resources resolved, and it does not show that anything is running.

Suppose the environment is edited while the session works. The edit goes to `POST /v1/environments/{id}`, on the same path where `GET` retrieves the environment and `DELETE` removes it with a 204 response. The updated config is used only by new containers. The existing session stays on its original config.

Later still, someone archives the environment with `POST /v1/environments/{id}/archive`. The session continues, yet no new session may reference that environment. The environment is now read-only, and the archive cannot be reversed.

| Event | What happens | What does not |
| --- | --- | --- |
| Session create, no `initial_events` | Resources resolve and the session is registered | Work start, sandbox provisioning |
| Environment update | New containers use the change | Existing sessions changing config |
| Environment archive | New sessions are shut out | Existing sessions stopping |